**How to Set Up an AI Center of Excellence in a Life Sciences Organization**

A center of excellence, as Anthropic's Enterprise AI Transformation Guide for Life Sciences describes it, is a specialized team dedicated to sustaining and expanding AI capability. The steps below arrange the guide's recommendations from Step 3, "Scale impact," into a working sequence.

1. **Place the center in the wider plan.** The guide lists centers of excellence that include scientific domain experts as one of three requirements for going from successful pilots to organization-wide adoption. The other two are structured training that builds real capability, and governance that scales with adoption while protecting patient safety and compliance.

2. **Define the work.** Give the center responsibility for developing best practices across functions, for providing technical support and troubleshooting, and for testing new use cases systematically.

3. **Set the structure.** Anthropic recommends clear accountability. It also recommends cross-functional representation, meaning members drawn from different parts of the organization, which in the guide's account prevents siloed thinking.

4. **Staff the team with three kinds of members.**
   - Technical architects understand integration and data flows.
   - Domain experts, drawn from each major function, translate scientific needs into AI opportunities.
   - Data scientists tune performance and spot emerging capabilities.

5. **Check coverage of functions.** Because the guide calls for domain experts from each major function, compare the membership list with the organization's major functions and fill any gap.